In a Claude Code `github` or `git` marketplace source, `path` gives the location of the marketplace file inside the repository. The marketplace file is the `marketplace.json` that defines a plugin marketplace's name, owner, and plugin entries. If you leave `path` out, it defaults to `.claude-plugin/marketplace.json`. This source spells the default out:

```json
{ "source": "github", "repo": "acme-corp/plugins", "path": ".claude-plugin/marketplace.json" }
```